**Briefing: the Zoom plugin's preflight runbook for Meeting SDK on Windows**

Anthropic's knowledge-work-plugins repository on GitHub contains a partner-built Claude plugin for planning, building and debugging Zoom integrations. Among its skills is one for the Zoom Meeting SDK on Windows, and that skill's folder holds a file titled "Meeting SDK Windows 5-Minute Preflight Runbook". The full path is `partner-built/zoom-plugin/skills/meeting-sdk/windows/RUNBOOK.md`. Its opening instruction sets its purpose: "Use this before deep debugging."

*Status of the file.* The skill is entered through `SKILL.md`. The runbook describes itself as an operational convention that is recommended, and it states that it is not a required skill file.

*A caution about names.* Zoom's SDK and API names can drift from one version to another, the runbook warns. Before a release, developers should validate the current names against the docs or the raw docs.

*Where the checks begin.* The first check concerns the integration surface, meaning the way the project connects to Zoom. A team should confirm that it is embedding meetings through the Meeting SDK for Windows, and that the project is not relying only on a REST `join_url`.

*Choice of interface.* The same check recommends an order of work. The default, full UI comes first, and a custom UI follows once joining and starting meetings is stable. Wrapper platforms, which the runbook lists as Web, React Native and Electron, require extra runtime and bridge checks.